**`anthropic_federation_rule_workspace` and `applies_to_all_workspaces`**

`anthropic_federation_rule_workspace`, in the Anthropic Terraform provider, enables a federation rule in one more workspace, in addition to the one that the rule's own `workspace_id` enables. Its effect depends on the rule's `applies_to_all_workspaces` setting. While that is `true`, the rule is enabled in every workspace, whatever its `workspace_ids` list holds. Creating or destroying an `anthropic_federation_rule_workspace` then only edits that list.